**Getting Chat and Cowork totals right**

Adding up only the Chat and Cowork figures leaves out usage once a Claude Enterprise organization runs the unified Claude experience. Spend, token, and message totals need one more entry, the line reported as Chat and Cowork unified. Counting and billing work as before, and only the place where the usage is filed differs. Headcount is handled differently: the number to use for it is the overall active users count.